**At once, about 30 seconds, or all the way to the end**

How long a command keeps running after a pause varies on a self-hosted Claude Managed Agents server. With the release's sandbox images it usually ends immediately, or in roughly 30 seconds provided that the worker still responds. Other workers may finish it. Verify the effects of the last tool calls and stop the sandbox, because an "interrupted" label proves little: a queued command or file write with that label can still be started by any worker while the agent's status is `pausing`.